**Worked example: choosing scopes for a Zoom Phone fax integration**

A developer is building an app that uploads a document, faxes it, looks through fax logs and downloads fax files. The granular OAuth scopes reference in the Zoom plugin for Claude (`partner-built/zoom-plugin` in anthropics/knowledge-work-plugins) gives the scope for each Zoom Phone Fax endpoint.

*Uploading and sending.* "Upload fax file" and "Send fax" share one set of scopes: `phone:write:send_fax`, `phone:write:send_fax:admin` or `phone:write:send_fax:master`. No separate upload scope is listed.

*Reading logs.* "Get extension's fax logs" lists `phone:read:list_fax_log`, `phone:read:list_fax_log:admin` and `phone:read:list_fax_log:master`. "Get account's fax logs" and "Get fax log details" list only the `:admin` and `:master` versions, so the unsuffixed `phone:read:list_fax_log` is not listed for them.

*Downloading.* "Download fax file" uses a different resource name: `phone:read:fax_log`, `phone:read:fax_log:admin` or `phone:read:fax_log:master`. The name suggests log details, but "Get fax log details" uses `list_fax_log`, not `fax_log`.

If the app calls all six Fax endpoints at the `:admin` level, three scopes cover them:

```
phone:write:send_fax:admin
phone:read:list_fax_log:admin
phone:read:fax_log:admin
```

With unsuffixed scopes, four endpoints are covered by the listing: Get extension's fax logs, Download fax file, Send fax and Upload fax file. These four are also the only endpoints with an unsuffixed scope among the Zoom Phone groups Dial by Name Directory, Emergency Addresses, Emergency Service Locations, External Contacts, Fax and Firmware Update Rules.